The link used to preview a Canva design and to attach it in HubSpot is `urls[0]`, the first entry of the `urls[]` array in a finished export job. That array is available once `GET /exports/{job_id}` reports `status == "success"`. The job itself begins with a request containing `design_id` and a `format` such as `{ "type": "png", "export_quality": "regular", "pages": [1] }`, sent to `POST /exports`. The canva-creator skill in Anthropic's small-business plugin lays out this procedure in its Canva API reference.